**The court granted a continuance and our hearing moved. How do I change the date in the clinic plugin's tracker?**

Use the `--update` mode of the `/deadlines` skill in the legal-clinic plugin (anthropics/claude-for-legal), passing the deadline's ID:

```
/deadlines --update [id]
```

A due date that moved because of a court continuance is one of the common updates the mode handles, along with reassigning a deadline to a different owner and adding notes. Each update writes a dated note inline, so the entry keeps a visible history of its changes. As with any write to the ledger, the skill's instructions have Claude confirm the change before committing it.